**Do the version and beta headers change between Anthropic, AWS and Google Cloud?**

*We're moving a script that lists agent versions from the Claude API to a cloud platform. I figured each platform has its own beta string that I'd have to look up.*

For List Agent Versions, the beta Managed Agents endpoint, the documented example requests use identical values on the Claude API, Claude Platform on AWS and Google Cloud (Anthropic managed):

```
anthropic-version: 2026-10-21
anthropic-beta: managed-agents-2026-04-01
```

What differs among the three examples is the URL and the authentication. The Claude API example sends an API key as a bearer token, the AWS example signs with `--aws-sigv4` and adds `anthropic-workspace-id`, and the Google Cloud example uses a `gcloud` access token.